Each quarter, Ingrid's team checks a product catalog's several hundred statements against many supplier documents. One agent given the whole pile accumulates every document in its context and starts skimming partway through.

A Claude Code dynamic workflow is the tool for this. Claude writes a JavaScript script that spawns subagents, each with a clean context, and the `Workflow` tool runs it in the background. A workflow is the right choice over a single agent or subagents when the task outgrows one context window (many items, many sources), when it needs verification that can't be skipped, or when it is a process that will be repeated. Ingrid's job meets all three conditions. The cost is tokens, since many subagents use substantially more of them, and a run is capped at 1,000 agents. Smaller tasks still belong with single agents or subagents.